Mid-conversation tool changes, the Claude API feature for adding or removing tools between turns while the prompt cache stays intact, was in beta on four models when Anthropic announced it on July 24, 2026. Those models were Claude Fable 5, Claude Mythos 5, Claude Opus 5, and Claude Opus 4.8.